A training coordinator at a hospitality company has an animated onboarding sequence that is almost right. One caption has a typo, a headcount figure changed last week, and the final transition runs too fast for new hires to read. She wants to fix these three details without rebuilding the whole thing.

If the sequence was made with Claude Motion, she can. Claude Motion, generally available on Claude's Team and Enterprise plans, animates charts, text, shapes, and images, and Claude writes those animations as code. Because the animation is code, any word, number, or timing in it can be edited. Anthropic's changelog puts it this way: "animate your charts, text, shapes, and images, then change any word, number, or timing." Her caption is a word, the headcount is a number, and the transition speed is a timing, so each of her fixes is covered.